No review is required when the only people who will sign in to a Sign in with Claude app (beta) belong to your Claude Console organization. The tradeoff comes later, because widening the audience can cut off those members until Anthropic approves the OAuth app. To set up the restriction, open the **Settings** tab, pick your organization under **Who can link**, and save. The app then shows **Active**, and people outside the organization can't sign in.